Curious how much she has been leaning on Claude Code this month, a developer at a radiology practice asks her manager for the team's numbers. The manager finds nothing to show her. Their Claude Enterprise organization has the HIPAA configuration applied, which brings Claude Code (local mode) and Cowork (local mode) under its Business Associate Agreement (BAA) with Anthropic.

Under that configuration, Claude Code usage analytics is not available, and no setting turns it on. The developer can still get usage reports in the Claude Code terminal with any of three commands:

```
/usage
/stats
/insights
```

All three terminal usage reports are available without action from an Owner, and the BAA covers them, so members can use them while processing protected health information.